**Briefing: Anthropic's Shortcut and Hex webinar on Claude Opus 4.6**

*What it is.* "Building Products on Claude Opus 4.6 — A Customer Success Story with Shortcut and Hex" is an Anthropic webinar available on demand. Its subject is how two companies, Shortcut and Hex, run the Claude Opus 4.6 model in production to power sophisticated, complex AI experiences.

*How Anthropic frames it.* On the webinar's page, Anthropic writes that Opus 4.6 "changed the game" for some of its startups. That assessment is Anthropic's own, and it is made about some startups, not all of them.

*Who speaks.* Three people are featured:

- Nico Christie, Co-Founder and Chief Product Officer at Shortcut
- Olivia Koshy, Product Lead at Hex
- Carly Ryan, from Applied AI at Anthropic

Christie and Koshy are the two product builders from the customer companies, and Anthropic describes both as having gone deep on Claude Opus 4.6 in production. Ryan is the member of Anthropic's own team who appears alongside them.

*What is shown.* The session contains two live product demos. Shortcut and Hex each demonstrate how they integrated Claude Opus 4.6 into their product, and Anthropic says the demos use real workflows and real results.